The desk settlement procedure in Section 9 of the fictional Acme Insurance manual, part of the desk_agent eval in Anthropic's claude-cookbooks repository, opens with five steps worked in order. Step 9.1 checks coverage in force, 9.2 applies exclusions, 9.3 determines which coverage responds, 9.4 builds the adjusted repair cost, and 9.5 runs the total loss test. Any one of the first three steps can end in the verdict DENY.